Kenji, a risk officer at an asset manager, thinks the valuation in a colleague's Claude-generated biotech memo looks comfortable. He would discount harder and assume worse odds, but he doesn't want to rebuild the model to prove it.

Claude's first due-diligence memo is a starting point rather than the deliverable. Its scenario ranges move with the discount rate, probability weights and dilution assumptions, so those inputs can be stress-tested with a follow-up prompt:

```
Rerun the scenario summary with a higher discount rate and a lower probability of success. Which scenario boundaries move the most, and at what inputs does the mid-range case stop holding?
```

In the example memo, the mid-range case is ambiguous data with a 6-month delay and a dilutive raise. Kenji pushes on the inputs he would defend differently before the model shapes his number.